**If compaction shrinks the context mid-run, the tokens it summarized are gone, so they get refunded to the task budget, right?**

They are not refunded. With task budgets on the Claude API (beta, header `task-budgets-2026-03-13`), a server-side compaction, which summarizes context, does not reset the budget when it happens during a turn. A turn here means all the work done in response to one user message without tool results, possibly over several requests. Whatever that turn consumed before the compaction stays charged to it. Suppose `total` is 64,000 and the turn has used 40,000 tokens when compaction runs. Those 40,000 still count, and the turn carries on with what is left. A fresh budget arrives only with a new turn.